**Getting hook configuration into Claude Code execution events**

To inspect the configuration behind a hook run in Claude Code's OpenTelemetry output, setting `OTEL_LOG_TOOL_DETAILS=1` is necessary but not sufficient. Detailed beta tracing has to be enabled as well, and that tracing is likewise not enough by itself. Once both are on, the `hook_execution_start` and `hook_execution_complete` events carry the JSON-serialized hook configuration. The attribute that contains it is called `hook_definitions`.